**Comparison: two terminal value methods in the initiating-coverage skill**

A discounted cash flow valuation needs a terminal value for the years beyond the forecast. Task 3 of the initiating-coverage skill, in the equity-research plugin of Anthropic's anthropics/financial-services repository, offers two ways to calculate it.

| | Perpetuity growth | Exit multiple |
|---|---|---|
| Status | Preferred | Alternative |
| Formula | FCF(2029) × (1 + g) / (WACC - g) | EBITDA(2029) × Exit Multiple |
| Starting figure | Final-year unlevered free cash flow (FCF) | Final-year EBITDA |
| Key assumption | Perpetual growth rate g, typically 2.0-3.0%, with 2.5% as base case | Current peer trading median, for example 12-15x EBITDA |
| Illustrative result | $500M × 1.025 / 0.083 = $6,175M | $800M × 13x = $10,400M |

Perpetuity growth carries a ceiling: g should not exceed long-term GDP growth. It also draws on two earlier calculations. Unlevered FCF comes from the financial model's DCF Inputs tab, where EBIT × (1 - tax rate) gives net operating profit after tax (NOPAT), depreciation and amortization are added, and capital expenditure and the change in net working capital are subtracted.

The weighted average cost of capital (WACC) is (E/V × Cost of Equity) + (D/V × Cost of Debt × (1 - Tax Rate)), where E is equity, D is debt and V is their sum. The skill's illustration, with 90.9% equity costing 11.35%, 9.1% debt costing 6.5% before tax and a 25% tax rate, yields 10.76%. Rounded to 10.8%, less g of 2.5%, it produces the 0.083 in the table.

The instruction is to "Choose one method or average both." Because the Task 3 workflow file sticks to execution steps, it sends readers to `valuation-methodologies.md` for terminal value methods and WACC details, as well as DCF, comparable companies and precedent transactions theory.